Concrete numbers are what a developer needs before picking an allowance for a package-upgrade bot that runs shell commands through Claude. How much does one round of "think, run a command, read the output" use up?

Task budgets (beta, header `task-budgets-2026-03-13`, supported on models such as `claude-opus-5-6`) give Claude an advisory token countdown for an agentic loop. Anthropic illustrates the arithmetic with a security audit that has one `bash` tool and `task_budget: {type: "tokens", total: 100000}`:

| Request | Counted against the budget | `remaining` after |
| --- | --- | --- |
| 1 | 5,000 (thinking plus `tool_use`) | ≈ 95,000 |
| 2 | 6,800 (2,800 tool result plus 4,000 thinking and tool call) | ≈ 88,200 |
| 3 | 7,200 (1,200 tool result plus 6,000 final report) | ≈ 81,000 |

These amounts are illustrative, but the method carries over to the bot. For each request, add the new command output to what Claude generates, and ignore resent history.